**The "Blocked" effective ceiling on Claude Enterprise plans**

A "Blocked" effective ceiling grays out a connector tool for a member whose role is set to "Custom." The effective ceiling is the stricter of the organization-wide tool policy and the highest grant across the member's custom roles. It is "Blocked" when that highest role grant is "Blocked," whether the policy is "Always allow" or "Always ask." It is also "Blocked" when the organization-wide policy itself is "Blocked," and then the role grant makes no difference.